A feature working on the first-party Claude API is no proof that it works where a team actually deploys. For traffic on Bedrock, Vertex, Foundry, Claude Platform on AWS, or Claude Models on Google Cloud (Anthropic managed), confirm support for each cost lever before estimating what it might save. An unsupported lever is dropped from sizing and ranking, then recorded under "skipped" along with the availability reason.